Some broken links vanished from the reports of a website audit tool. Its code overwrote the latest result for a scan whenever Claude's response had been dropped from the history, for example after `max_tokens` cut it off in the middle of a tool call.

With async tool calls on the Claude API, a message holds one result per call, so replacing is correct. But when the last `user` message has a progress update (a late result with `"status": "running"`), the replacement must contain the output of both results, or the update's output is lost. It takes the `status` of the new result, running or final:

```json
{
  "type": "tool_result",
  "tool_use_id": "toolu_01",
  "content": "Job 9: 80 pages so far, broken link on /about. All 200 pages done, broken link on /faq",
  "status": "completed"
}
```

"So far" can remain, because the API tells Claude a late result's `status`.